Tanium Cloud, an endpoint security and management product, is available to buy through the Claude Marketplace. An organization that has an existing Anthropic commitment can apply that commitment to the purchase. The listing offers a "Request to buy" option and invites buyers to contact the team to find the right path for their organization.